Priyanka, a data engineer at a university press, labels every non-personal, non-group grant on a Claude project as "everyone". A colleague points out that some of those grants reach only part of the staff.

The Claude Compliance API's List project collaborators endpoint (`GET /v1/compliance/apps/projects/{project_id}/collaborators`) separates two broad kinds of grant. An entry with `type: "organization"` gives a project role to an entire organization, which is identified by its UUID in `organization_uuid`. An entry with `type: "organization_role"` is narrower: it gives a project role to all organization members who hold one specific organization-level role, and that role is named in the entry's `organization_role` field.

Priyanka should reserve "everyone" for `"organization"` entries and label the others with the value of `organization_role`. That field differs from `role`, which states what was granted on the project itself: `"admin"`, `"editor"`, `"owner"` or `"viewer"`.